**HIPAA readiness and the schema boundary**

HIPAA readiness eligibility extends to Claude structured outputs, provided that protected health information (PHI) stays out of JSON schema definitions. The ban covers property names, `enum` values, `const` values, and `pattern` regular expressions. The API compiles schemas into grammars and caches them separately from message content, and those cached schemas don't get the same PHI protections. PHI should appear only in prompts and responses, where HIPAA safeguards protect it.